Priya, an analyst at an investment club, has four quarterly financial PDFs and one question that spans all of them. So far she has opened each file in turn and copied numbers into a notes file before trying to reason across them.

The Claude Cookbook recipe "Using Haiku as a sub-agent" (published March 13, 2024) describes a Python pattern on the Claude API that fits this job. A sub-agent is a model call that handles one piece of a larger task. In the recipe, Claude Haiku 5.5 (`claude-haiku-5-5`) sub-agents extract the relevant information from several PDFs concurrently, and their outputs are combined into one text. That text and the user's question then go to a more powerful model, Claude Opus 5.5 (`claude-opus-5-5`), which writes the final answer. Haiku does the reading of each report, and Opus does the synthesis across all four.